Midway through a long conversation, a Skill becomes relevant and Claude loads its instructions. From then on, those instructions occupy the same context window as the earlier turns, the system prompt, the request being answered and the names and descriptions of other Skills. Every token in the file competes with that material for a resource best treated as a public good. This is why the `SKILL.md` file of an Agent Skill should be kept concise despite being read only on demand.